**What happens to the other processes in an MCP Inspector `--load-workers` run when one of them stops or crashes? Do I lose everything if I hit Ctrl+C?**

A stop in one worker spreads to all of them. When a worker ends early, the CLI halts the remaining workers and gives them the same `stoppedEarly` reason. Pressing Ctrl+C likewise stops every worker, and you still get the merged summary, so interrupting doesn't throw away the results.

An outright worker failure is handled differently. The CLI waits for the other workers to stop, then exits with the failed worker's own exit code, reported as `load_worker_failed`.